A developer at a travel agency is building the web endpoint that will approve or reject staff prompts to Claude. She wonders how the conversation will arrive, and how to tell real traffic from a stranger posting to her URL.

With Inference hooks, available to Claude Enterprise organizations, that endpoint is called the AI security server. When a user submits a prompt on a governed surface, Anthropic sends an HTTPS `POST` to the endpoint the organization configured. The request body carries the conversation transcript.

For authenticity, requests are signed according to the Standard Webhooks specification (https://www.standardwebhooks.com/), which lets the server verify that a request came from Anthropic. Signing applies once the organization generates its signing secret. So the agency needs to generate that secret, and her handler can then verify each signature before evaluating the transcript and returning its allow or deny verdict.